**PHP SDK, parent key, filtering on a couple of project IDs and no tags at all. Why the 400?**

One likely cause is an organization without access to project tags. In Claude Platform's usage and cost analytics API (beta), a parent organization's key can filter by `claude_project_ids` (`claudeProjectIDs` in PHP) or group by `claude_project_id` only if every organization that the request reads has that access. Otherwise the request returns a `400` error, even with no tag in it.

Leave that organization out by listing the others in `organization_ids`. PHP spells it `organizationIDs`. It's `organization_ids[]` in cURL, `organizationIds` in Java, `OrganizationIds` in C#, and `OrganizationIDs` in Go.